For a music-library tagger written in Python, the developer wants to detect when Claude, called through the Claude API, asks a tool to file an album under the genre `R&B/Soul`. The first draft searches the serialized tool input, meaning the JSON text of the arguments Claude sent, for that substring.

Raw string matching on serialized input should never be used, because Unicode and forward-slash escaping differs between Claude model versions. Parse the JSON first and test the decoded value:

```python
import json

# raw_input holds the tool input as JSON text
args = json.loads(raw_input)
if args["genre"] == "R&B/Soul":
    file_album(args)
```

Here `genre` and `file_album` belong to the tagger itself. A JavaScript version of the app does the same thing with `JSON.parse()`. Once the text is parsed, the comparison runs on the actual value rather than on one particular way of escaping it.